**Q: I always run `/remote-control` whenever Claude Code loses its remote connection. Today it said "Another connection took over this session." Same fix, right?**

Only if you want the session back. Remote Control connects a local Claude Code session to claude.ai/code and the Claude app, and three of its failure reasons mean the session changed somewhere else:

- **Another connection took over this session**: another device or Claude Code session now holds it. Running `/remote-control` takes it back, so do that only on purpose.
- **This session was ended or archived from another device or app**: run `/remote-control` only if you want the session again. Claude Code reopens an archived session.
- **The server no longer reports this session**: someone may have deleted it from another device or app.

For other failure reasons, `/remote-control` is the normal way to reconnect.